# Test checklist: a Skills API client after removing `skills-2025-10-02`

A client for the Claude API's Skills API, the endpoints that manage Agent Skills and their versions, sees different shapes once it stops sending the `skills-2025-10-02` beta header. The checks below confirm that the client matches the current behavior.

**Uploads**
- A bundle with `SKILL.md` at its root is accepted. The beta demanded a top-level directory whose name matched the Skill `name`.
- The stored paths are identical whether the bundle uses the root layout or the directory layout.

**Version URLs**
- Requests address a version by its `skver_...` ID. The beta put an epoch-microsecond string in that position.
- An ID recorded during the beta with the `skill_version_` prefix is accepted as input.

**Lists**
- The parser expects `{ data, next_page }` and does not look for `has_more`, which belonged to the beta's `{ data, has_more, next_page }`.
- Requested `limit` values stay between 1 and 1,000, and omitting `limit` gives the default of 20.
- Assertions on version order expect the newest version first. Tests written for the beta assumed the oldest came first.
- No fixture reuses a page cursor obtained with the header, since cursors do not carry across shapes in either direction.

**Response types**
- Code refers to `Skill` and `SkillVersion` for the resources, and to `DeletedSkill` and `DeletedSkillVersion` for deletions.
- References to per-operation beta types, such as `CreateSkillResponse` and `GetSkillResponse`, have been replaced.